**I thought a key with write:members could remove anyone from Claude Enterprise. Why do my deletes get rejected?**

The scope is necessary, but two limits apply to `DELETE /v1/organizations/users/{user_id}` in the Claude Enterprise Admin API even when your key has it.

First, the endpoint cannot remove a member who holds an administrative role, meaning `owner`, `membership_admin`, or `primary_owner`. Check the person's `role` field to see whether this is the cause.

Second, if your identity provider manages membership through SCIM provisioning, removals return 400. In that setup the identity provider is the only place where the member can be removed, so point your offboarding step there instead of at the Admin API.